**Style guide: writing tool results that carry outside text**

These conventions apply to Python tools in a Claude API agent with async tools, where a result can reach the conversation long after its call. The running example is a tool that reads a support ticket.

**Placement.** Ticket text goes to Claude inside the call's `tool_result` block. It does not belong in a `system` prompt or a plain user `text` block.

**Trust.** No tool output is trusted, whichever moment it arrives: first results, late results and the output of other tools during a running call all get the same treatment.

**Label.** The tool's code writes a statement of origin into the same result that carries the text. For an email, it would say that the text is the body of an email from an outside sender.

**Escaping.** Before third-party text enters the result, `<` becomes `&lt;` and `>` becomes `&gt;`.

```python
def ticket_result(ticket_text: str) -> dict[str, str]:
    escaped = ticket_text.replace("<", "&lt;").replace(">", "&gt;")
    return {
        "status": "completed",
        "content": f"The following is a support ticket written by an outside customer.\n\n{escaped}",
    }
```

The agent loop places `status` and `content` in the `tool_result` block.

**Exception.** Text that Claude has to see exactly, such as source code that it edits, is left unescaped.

**Limits.** Distrusting output, labeling it and escaping it lower the risk of prompt injection, and some risk remains. Checks in application code are what tool output cannot get past. These conventions matter because a crafted ticket can still affect which approved step or listed value Claude uses, and the moment at which it does.